**Cloud recording and local recording with Zoom breakout rooms**

Cloud recording in Zoom captures only the main session of a meeting that uses breakout rooms, according to the Zoom plugin's breakout rooms reference. Local recording has a different limit: it captures only the room that the recorder is in. The reference adds a restriction on hosts, who cannot record breakout rooms they are not in.